A router on the Claude API might keep one constant prompt and tool set for model A and another constant pair for model B. Constancy within each model is not enough under preserved thinking. If B runs the prefix check on thinking blocks that A produced, B's request differs from the conversation those blocks recorded, and the check sees an edit. Such a pair of models needs identical values in two request fields: `system` and `tools`.